Release 0.18.0 of self-hosted Claude Managed Agents, and those before it, enforce access less finely than the release that you may be rolling back from. They disregard an environment's own host list and any changes to what a role may do, so apply those limits in your firewall or identity provider. If you run your own authorization service, these releases query it about whole resources, such as a memory store, never their parts. Turn any rule that denies a part into a denial of the whole resource before rolling back.